**Subagent files missing after resuming from a store**

If a session resumed from external storage has its main transcript but none of its subagent files, check which optional methods the adapter implements. To resume from a `SessionStore`, the Claude Agent SDK writes the stored transcript into a temporary config directory for the Claude Code subprocess. Restoring subagent files there depends on one optional method, and without it nothing beyond the main transcript is materialized. That method is `listSubkeys` (`list_subkeys` in the Python SDK).